Expect to test and optimize a prompt that routes support tickets with Claude, because that work is often required before it is production ready. Judging the prompt in advance is difficult. Readiness is determined by measuring performance against the success criteria and thresholds set earlier, for example 95 percent accuracy out of 100 tests. Getting those measurements means running evaluations on the prompt after deploying it in a test production setting.